Revocation of a leaked connect token does not guarantee that every request through a Claude Enterprise MCP tunnel succeeds straight away. The person who copied the token may still have connections open, and over those connections they can take requests meant for your MCP servers, which can then fail. This lasts until the open connections end: within about 5 minutes, or within 1 hour if Anthropic's token check is in an outage. With only the token, the holder can't read what they take.